**I added a prompt to my MCP server and expected it to fire whenever the conversation turned to travel. Why doesn't it trigger by itself?**

That is how prompts are designed. In the Model Context Protocol (MCP), prompts, the reusable templates a server offers, are user-controlled. They need an explicit invocation from the user and are not triggered automatically.

You may be thinking of tools, which are model-controlled: the model decides when to call those. Resources are different again, since the application controls them. For your travel template to run, the user has to choose it, for instance through a slash command like `/plan-vacation`, a command palette, a dedicated button or a context menu, depending on what the AI application provides.